The MCP Apps Working Group is the Model Context Protocol (MCP) community group that defines, evolves, and maintains the official extension for interactive user interfaces over MCP. Its oversight covers six things: the extension specification, the SDK, reference implementations, the security model, conformance work, and guidance. The goal behind this work is that apps can run safely and consistently across independent MCP hosts. By group type it is a Working Group (WG).